**My hook's `dir/**` condition stopped matching nested folders**

*I have a Claude Code hook whose `if:` condition uses `src/**`. It fires for the top-level `src` but not for `packages/app/src` anymore. My deny rule with the same pattern still catches both. Bug?*

It's an intended change. Claude Code 2.1.214 (July 18, 2026) changed single-segment `dir/**` patterns in hook `if:` conditions to match only `<cwd>/dir`, the folder directly under the current working directory. For matching at any depth, write `**/dir/**`. In your case:

```
src/**      matches only <cwd>/src
**/src/**   matches src at any depth
```

Your deny rule behaves differently because `deny` and `ask` permission rules kept their any-depth match. Only the hook conditions need rewriting.